**We treat refusal fallbacks as something to bolt on later if users complain. Same approach for `claude-fable-5-2`?**

For new Claude Fable 5.2 code, include them from the first version. The default for `claude-fable-5-2` on the Claude API should be to send the server-side `fallbacks` parameter, because fallbacks are opt-in and a refused request without one simply stops. Three pieces go together: the beta messages call, the beta header `server-side-fallback-2026-07-01`, and the fallback model `claude-opus-4-8`. In the PHP SDK:

```php
$message = $client->beta->messages->create(
    model: 'claude-fable-5-2',
    maxTokens: 16000,
    messages: [['role' => 'user', 'content' => 'Draft release notes for v2.']],
    fallbacks: [['model' => 'claude-opus-4-8']],
    betas: ['server-side-fallback-2026-07-01'],
);
```

This is a beta feature, and providers without server-side support need a client-side retry instead.